An IT coordinator hears that a colleague wants a small gadget showing Claude's permission prompts on her desk, and asks whether that connection is a regular, supported part of the app.

According to Anthropic's claude-desktop-buddy repository, it is not. The Bluetooth Low Energy (BLE) API that connects Claude Cowork and Claude Code in Claude for macOS and Windows to maker devices is intended for makers and developers and "isn't an officially supported product feature." It is also opt-in: the API is only available when the desktop apps are in developer mode.

The colleague turns that mode on through Help → Troubleshooting → Enable Developer Mode. She can then open Developer → Open Hardware Buddy…, click **Connect** and pick her device from the list. On macOS, she grants the Bluetooth permission requested on first connect. Without developer mode, the BLE API is unavailable to her device.